**Running MCP tunnel setup again on Helm after clearing the domain**

To make setup run again on a Claude Enterprise MCP tunnel once its stored domain is gone, Helm users who don't have Argo CD chain three commands: an upgrade at the chart version and digest they recorded, a rollout status check, and a listing of the gateway pods. The upgrade carries the flag `--set setup.force=true`. The example assumes the install name `mcp-tunnel` and, for a research preview tunnel, release 3.0.0 or newer.

```bash
helm upgrade mcp-tunnel oci://us-docker.pkg.dev/anthropic-public-registry/charts/tunnel:<chart-version>@<chart-digest> \
  -n mcp-tunnel -f values.yaml --set setup.force=true &&
  kubectl -n mcp-tunnel rollout status deployment/mcp-tunnel &&
  kubectl -n mcp-tunnel get pods -l app.kubernetes.io/component=gateway
```